**Q: I'm a member of our GitHub org but not an owner. I assumed I could add the Claude app to our repo myself, yet my Claude project still can't use it. What went wrong?**

Nothing is broken; the install is waiting on someone else. When a repository is owned by a GitHub organization, only an organization owner can complete the Claude GitHub App install. Since you aren't an owner, GitHub sent the owner an install request instead of finishing it.

Your project can't use that repository until the owner approves the request, so ask them to approve it on GitHub. This applies to Claude Projects, which are in public beta on Pro, Max, Ultra, Team, and Enterprise plans.